**The tool result as a failure report**

A tool result (`tool_result` content block) is what a client sends to Claude through the Messages API in answer to a tool call. Under fine-grained tool streaming, enabled with `eager_input_streaming`, it also serves to report bad input. The accumulated input of a call might be invalid or incomplete JSON, and in that case the tool cannot be run. The client reports the failure to Claude in a tool result instead. A strict tool call whose block stays open is the exception and is left out of the next request.